The maintainer of an open-source starter kit for research bots gets an issue asking which web-browsing setups in the kit avoid data retention. She wants the README to answer precisely.

On the Claude API, the relevant term is Zero Data Retention (ZDR), and two routes qualify. The basic tool versions, `web_search_20250305` and `web_fetch_20250910`, are ZDR-eligible. A `_20260209` or later version is not eligible by default, because its dynamic filtering of search results relies on internal code execution, but it can be used with ZDR once that filtering is switched off through `allowed_callers`:

```json
{
  "type": "web_search_20260209",
  "name": "web_search",
  "allowed_callers": ["direct"]
}
```

One caveat belongs in the README too. A ZDR-eligible web fetch configuration doesn't govern the sites that Claude visits: the publisher of a fetched page might retain any parameters passed to the URL.